Setting up @Claude and debugging it are the tasks served by one particular plugin in Anthropic's anthropics/claude-tag-plugins repository on GitHub. Many plugins there connect the @Claude agent to a SaaS service such as Asana, Confluence or Datadog. The one aimed at @Claude's own setup and troubleshooting is a Claude Code plugin named claude-tag-troubleshoot, and it sits in the repository folder of the same name.